Rafael tracks fan and traveller tweets for a sports tour operator. His prompt asks Claude for "Positive" or "Negative", and his workaround has been rereading by hand every tweet with an exclamation mark, in case the praise is fake.

Multi-shot prompting, which means giving Claude several sample input/output pairs, addresses this in the prompt itself. The improved prompt has three additions: a clear positive example, a sarcastic example, and context explaining why sarcasm should be treated carefully.

```
<sample_input>
Great game tonight!
</sample_input>
<ideal_output>
Positive
</ideal_output>

Treat sarcasm carefully: a tweet can sound positive while meaning the opposite.

<sample_input>
Oh yeah, I really needed a flight delay tonight! Excellent!
</sample_input>
<ideal_output>
Negative
</ideal_output>
```

The first pair sets the basic pattern for Claude, and the second shows that cheerful wording about a flight delay counts as negative.